A ferry operator wrote its own service for deciding which staff may do what, and its self-hosted Claude Managed Agents server consults that service. Now the crew-scheduling assistant is about to accept timetable PDFs. Looking over the existing rules, the developer notices that none of them mention files.

That gap needs closing before launch. The Files API, in preview on self-hosted servers, lets clients upload a document once and give it to an agent by ID. An operator who uses their own authorization service must give it rules for the `file:` actions. `file:get` and `file:attach` are two examples of those actions, so the rules should cover the `file:` group and not stop at those two names.

For comparison, role-based access lets administrators and the server API key reach every file, while the `developer` and `user` roles reach only their own uploads and the files of sessions that they can read.